In the Claude Console, the beta agent builder presents a Claude Managed Agents agent definition field by field. Its fields are the model and system prompt, MCP servers, tools, and skills. Within the first of these, the developer picks the model that the agent will use and writes the system prompt in a full-width editor. The remaining three cover remote MCP servers, the agent's tools, and Anthropic or custom skills.